**`track_progress: true` and the last steps of the Claude Code Action migration checklist**

`track_progress: true` appears in the Claude Code Action v1.0 migration checklist as an optional step, meant for those who need tracking comments in automation mode. Automation mode is the mode used when a `prompt` input is set, and by default it creates no tracking comments. The input works only with certain pull request and issue events and causes an error with unsupported ones.

```yaml
- uses: anthropics/claude-code-action@v1
  with:
    track_progress: true
```

The checklist's final item is to test the workflow in a non-production environment.